# Recipe: a command-line script that prints Claude's reply as it is written

**Goal.** Show text from Claude Opus 5.6 on screen piece by piece, using the Anthropic Python SDK and the Messages API.

```python
client = anthropic.Anthropic()

with client.messages.stream(
    model="claude-opus-5-6",
    messages=[{"role": "user", "content": "Hello"}],
    max_tokens=256,
) as stream:
    for text in stream.text_stream:
        print(text, end="", flush=True)
```

**How it works.** `client.messages.stream()` opens the stream inside a `with` block, and `stream.text_stream` yields the text fragments for the loop to print.

**What the script is spared.** Underneath, the API sends server-sent events. A program that skipped the SDK and integrated directly would have to process them on its own: `message_start`, then for every content block a `content_block_start`, its `content_block_delta` events and a `content_block_stop`, then one or more `message_delta` events, then `message_stop`. Anthropic advises using the client SDKs when streaming.

**Where the facts about the reply live.** The opening `message_start` event is too early to say why the reply ended, because its `stop_reason` is null and its `content` is an empty list. Its usage is only a starting figure, such as `{"input_tokens": 25, "output_tokens": 1}`. The `message_delta` event near the end supplies the stop reason, for example `"end_turn"`, and a cumulative count such as `{"output_tokens": 15}`. Calling `stream.get_final_message()` collects all the events into a complete `Message` object.

**When something fails midway.** The API can send an `error` event partway through a stream, and a raw HTTP client would see it as one more event. This script never will. The SDK ends the stream and the `for` loop reading it gets an error, so error handling belongs around that loop.